**Q: If I botch the JSON in my srt settings, it'll just fall back to the built-in defaults, won't it? That seems like the safe thing to do.**

No. When the Anthropic Sandbox Runtime (`srt`) finds a settings file that is empty, cannot be read or does not validate, it reports an error and exits. It does not fall back to its defaults of no network, no writes outside the default write paths and unrestricted reads.

The reason is that those defaults are a different config rather than a weaker one. Falling back would drop the file's `denyRead`, `allowRead` and credential rules along with everything else it said. The same rule covers a file you name with `--settings`, and that file must also exist.